An application security engineer has just finished debugging a complicated login flow with his coding assistant and now wants the same code checked for vulnerabilities. Should he ask in the same conversation? Anthropic's November 25, 2025 guide to CLAUDE.md files warns against it for Claude Code. According to the guide, debugging details left in the conversation color Claude's security analysis, which could cause it to overlook issues or concentrate on concerns that were already resolved.

The guide's answer is a subagent. Subagents in Claude Code maintain isolated context, so information from earlier tasks does not interfere with the new analysis. The engineer tells Claude to use a subagent for the security review as a distinct phase of work, separate from the debugging conversation.